**Q: Starting a new project on the Claude API with Claude Fable 5.2. A coworker says to begin at `medium` effort because that's the default. True?**

Your coworker has the default wrong. For Claude Fable 5.2 on the Claude API, the default effort level is `high`, and `high` is also the recommended place to begin. Effort is the setting that controls how much the model thinks, how many tool calls it makes, how long turns run, and how many tokens it spends.

Beginning at `high` doesn't mean staying there. Your use case may call for a higher or lower level, and your own evals should decide that. Run them at `high` first, try the neighboring levels, and move when the results support it.